**Q: "Proactive" sounds like a marketing word. Did Claude Duet ever catch something for a real user without being told to look?**

Anthropic reported one such case from its early testers. The company gave small business owners and entrepreneurs early access to Claude Duet, its app where Claude works as a proactive agent, and some used it to help run their businesses. One of them, Jess, gets a rundown from Claude Duet each morning. One day, without being asked, it flagged a property showing that was on her calendar for the wrong day. Anthropic quoted her reaction: "[This is] exactly the kind of thing I want caught without having to ask."